**Q: My HTTP hook in Claude Code says `It went directly, not through your proxy`. I do have a proxy, so where should I look?**

Start with the hook's server. When an HTTP hook in Claude Code reports `It went directly, not through your proxy`, check that the server the hook calls is actually running on your machine. The wording tells you the request went straight to its destination instead of passing through your proxy.

The other route is in the message itself: read the full text and follow the fix it gives. This advice holds for the Claude Code CLI, the Desktop app and cloud sessions, because all three wrap the same CLI.